**Q: For a Workload Identity Federation rule on the Claude API, I want to require a boolean claim and another value buried inside a nested object. Does the `claims` matcher handle those?**

Neither case fits it. The `claims` matcher is a map from string to string: each key names a top-level JWT claim, and each value is the exact string that claim must have. It suits a check such as a top-level `ref` claim equal to `refs/heads/main`.

Anything beyond that belongs in the `condition` matcher, which takes a Common Expression Language (CEL) expression. Use `condition` for nested claims, numbers, booleans, and complex values such as lists and maps. Both can appear in one rule's `match` block, in which case the JWT must satisfy both.